**Error `-32020` (`HeaderMismatch`) in MCP Streamable HTTP**

`-32020`, named `HeaderMismatch`, is the JSON-RPC error code that a Model Context Protocol (MCP) server MUST return, together with HTTP status `400 Bad Request`, when header validation fails. In protocol version 2026-07-28, any Streamable HTTP server that processes the message body MUST validate that header values, after decoding if Base64-encoded, match the corresponding values in the request body.

```json
{
  "jsonrpc": "2.0",
  "id": 1,
  "error": {
    "code": -32020,
    "message": "Header mismatch: Mcp-Name header value 'foo' does not match body value 'bar'"
  }
}
```